The Claude Max plan is a paid Claude subscription for individual consumers. Anthropic designed it for people who collaborate with Claude frequently and need more usage to work through a variety of tasks, and its usage limits are higher than those of the Claude Pro plan. Max is a plan for one person. An organization that wants to use Claude with its team should look at the Team and Enterprise plans instead.